**Can I get the stop reason from the last event of any type?**

*My stream parser for the Claude Messages API keeps only the opening event and whatever arrives at the very end. Surely one of those says why generation ended?*

Match on the event type rather than on position. The `stop_reason` field, which says why Claude stopped generating, gets its value in exactly one event type: `message_delta`. In the Python SDK it's at `event.delta.stop_reason`.

The opening event, `message_start`, does include the field, but it is `null` there. No other event type provides it at all. Change the parser so that it captures `message_delta` when that event passes by, and take values such as `end_turn`, `max_tokens` or `tool_use` from it.